Before recommending a plugin to his analytics team, Dmitri likes to know which parts run on their own when something happens, as opposed to the parts someone calls by name. He is reviewing the Databricks plugin for Claude.

The parts he is asking about are hooks, which run at particular events. The plugin's listing in the Claude plugin marketplace shows three of them. `PostToolUse` runs after a tool call. `SessionStart` runs when a session starts. `UserPromptSubmit` runs when a prompt is submitted.

Dmitri can therefore tell his team that the Databricks plugin has hooks at three moments: the opening of a session, the submission of a prompt, and the point after a tool call. These are listed separately from the plugin's skills and from its two commands, `/doctor` and `/setup`.